Supported models for offering Enterprise Frontier Safeguards (EFS) to customers, which is in beta, come from four model families.

- Fable: `claude-fable-5-2`, `claude-fable-5-1`, `claude-fable-5`
- Opus: `claude-opus-5-6`, `claude-opus-5-5`, `claude-opus-5`, `claude-opus-4-8`, `claude-opus-4-7`, `claude-opus-4-6`, `claude-opus-4-5-20251101`
- Sonnet: `claude-sonnet-5-6`, `claude-sonnet-5-5`, `claude-sonnet-5`, `claude-sonnet-4-6`
- Haiku: `claude-haiku-5-5`, `claude-haiku-4-5-20251001`

With these Claude models, an eligible customer's safety data is kept in a bucket that you or the customer holds.